Some customer queries reaching a Claude support chatbot need a person, and the bot has to notice this and hand them off. A team can evaluate that skill by setting proper handoffs against missed ones, meaning conversations that warranted a human yet stayed with Claude. An accuracy of at least 95 percent is the goal. Among the criteria for judging how well Claude performs its support tasks, this one goes by the name escalation efficiency.